The starting system prompt of the Account Intelligence Agent, the renewal-briefing breakout in Anthropic's agent-sdk-workshop, tells the agent "don't just summarize the data, interpret it." It also contains an output template organized as HEALTH/SIGNALS/RISKS/PLAY. Among the suggested ways to tune the prompt is taking that template out and checking whether the agent's output gets muddier.